# An annotated review prompt for Claude Sonnet 5

Below is the recommended wording for the step of a code review in which Claude Sonnet 5 looks for bugs, followed by notes on its parts.

```text
Report every issue you find, including ones you are uncertain about or consider low-severity. Do not filter for importance or confidence at this stage - a separate verification step will do that. Your goal here is coverage: it is better to surface a finding that later gets filtered out than to silently drop a real bug. For each finding, include your confidence level and an estimated severity so a downstream filter can rank them.
```

**"Report every issue you find."** This replaces cautious instructions like "be conservative" or "don't nitpick." Claude Sonnet 5 might honor those more faithfully than earlier models did, digging just as deep and spotting the bugs, yet staying silent about findings it rates below the bar. Uncertain and low-severity issues are named here so that they are kept.

**"A separate verification step will do that."** The line assigns filtering to a later point. The prompt remains usable when no such second step has been built, and taking confidence filtering out of the finding step often helps.

**"Your goal here is coverage."** Where the harness really does run a separate stage for verification, deduplication or ranking, Claude Sonnet 5 should be told in explicit terms that the finding stage is for coverage and not for filtering. This sentence does that.

**"Include your confidence level and an estimated severity."** The model's judgment is recorded on each finding instead of being used to discard it. A downstream filter can then put the findings in order using those two labels.